A tenant phones a law school clinic because her heat has been out for weeks and her landlord has sent a letter she does not understand. The student assigned to call her back wants a checklist so nothing basic is missed. The clinic uses Claude for Law School Clinics, a plugin from Anthropic's claude-for-legal GitHub repository, and the plugin's `/client-intake` skill has a practice-area intake template named `housing.md` for matters like this.

The `housing.md` template addresses five topics: housing type, what happened, lease and payment, habitability, and timeline. The broken heat falls under habitability, and the letter belongs under what happened and the timeline. An intake template lists its questions in the order they should be asked, so the student follows the file's sequence. A supervising attorney reviews the resulting work.